Before approving a new tool, the head of analytics at a publishing house wants to know whether it helps with every stage of her team's reporting work or only with charts. For the Rill plugin in the Claude marketplace, the listing answers with eight specialized skills, which it says cover the full Rill development workflow. They are rill-development (project structure and development patterns), rill-model (data models), rill-metrics-view (semantic-layer metrics views), rill-explore (interactive explore dashboards), rill-canvas (free-form canvas dashboards), rill-connector (connector configuration), rill-rillyaml (project-level settings) and rill-theme (theming). Rill is a code-first business intelligence tool, so her analysts get these skills when they work on Rill project files, where they load automatically, or by invoking them directly with a prompt.